Before a quarterly meeting, Marcus, a litigation paralegal, gets three different requests: one attorney wants updates from every firm, another wants a note to one firm only, and a third wants files to read without anything landing in Gmail.

The oc-status skill in the litigation-legal plugin (Anthropic's GitHub repository anthropics/claude-for-legal), which drafts status-request emails to outside counsel, has a flag for each:

```
/litigation-legal:oc-status --all
/litigation-legal:oc-status --slug=foo
/litigation-legal:oc-status --no-gmail
```

`--all` drafts for every active matter regardless of how recently it was updated. `--slug=[slug]` drafts for one matter only, as an ad-hoc request; the slug is the matter's identifier in the plugin's folders, and `foo` stands in for it here. `--no-gmail` skips creating Gmail drafts even if the Gmail MCP integration is available.